**Decision Guide: Does the Expedia Plugin for Claude Suit Your Trip?**

The Expedia plugin, found in the Claude marketplace with an "Add to Claude" link, brings travel planning into Claude. Four questions help in deciding whether it matches a given trip.

**1. Are you a traveler in the US?** The listing says that the plugin is currently available for travelers in the US, so this condition is the first one to check.

**2. Is the trip a matter of flights, hotels or both?** Those are the two things that the plugin searches, and its listing promises real-time prices and availability for each. The plugin provides three tools, meaning named functions that it makes available to Claude: `search_flights`, `search_hotels` and `get_hotel_pdp_offers`. One name refers to flights, and the other two refer to hotels.

**3. Where do you expect to book?** Planning is done inside Claude, while booking is done on Expedia. The listing puts it this way: "When you're ready, continue to Expedia to book." A traveler using the plugin should expect that move to Expedia once the flight or hotel has been chosen.

**4. Do Expedia One Key rewards matter to you?** Travelers who continue to Expedia and book there earn One Key rewards on eligible bookings. The word "eligible" is the listing's own condition, so the rewards are tied to bookings that qualify.

A US traveler who wants to search flights and hotels in Claude and is content to book on Expedia fits the use that the listing describes.